One million tokens is the upper figure for how much a Claude model can hold while responding, and most Claude models reach it, while some hold 200k tokens. That amount is not reserved for input. The history of the conversation and the output that Claude is generating both have to fit within it, so a longer history leaves less room for the reply. The capacity in question is the model's context window.